The agent exists and the session has been created, but a smart-thermostat company's engineer hasn't told it what to do yet. He wants it to look over the login code.

Instructions reach a Claude Managed Agents session as events. A plain request is a `user.message` event, sent with the Python SDK like this:

```python
client.beta.sessions.events.send(
    session_id=session.id,
    events=[
        {
            "type": "user.message",
            "content": [{"type": "text", "text": "Review the auth module"}],
        }
    ],
)
```

Two lists are involved. `events` is a list even when it holds a single event, and the message's `content` is a list of blocks, here one `text` block with the instruction. `session_id` selects the session that receives it. To see the full response, he opens the event stream before sending, because the stream carries only events that happen after it opens.